Enterprise Admin API key scopes are, in most cases, limited to the organization in which the key is created. That limit matters because a Claude Enterprise organization normally belongs to a parent organization, and one parent can hold several linked organizations. Three families of scopes can extend past the key's own organization: Compliance API scopes, group scopes, and the audit scope.